**Q: Our team runs Claude Code through Amazon Bedrock. A colleague told me Haiku 5.5 can be picked from the model list there now. Is that right?**

Your colleague is right. Claude Code 2.1.339 added Haiku 5.5 to `/model`, the command for choosing the model in a session, on Bedrock. The same release added it for two other cloud providers, Vertex and Foundry. With version 2.1.339, a session that connects through any of these three providers lists Haiku 5.5 when you type:

```
/model
```

If your installation is older than 2.1.339, it predates this addition.